When several teammates and Claude all touch the same document, each change is credited to its author, whether that author is a human or Claude. The people involved got access because the document's creator shared it with them, letting them view, comment, or edit. That creator is known as the owner. These rules on ownership, sharing, and attribution apply to every doc in Claude Docs.